# Two ways to create a PDF with reportlab

Creating new PDFs is one of the stated purposes of the `pdf` skill at `research-agent/.claude/skills/pdf/SKILL.md` in anthropics/claude-agent-sdk-demos, alongside extracting text and tables, merging and splitting documents, and handling forms. The skill, which carries a proprietary license with its terms in LICENSE.txt, is intended for cases where Claude fills in a PDF form or programmatically processes, generates or analyzes PDFs at scale. For generation it uses the Python library reportlab in two styles.

The first style is the canvas, a drawing surface imported from `reportlab.pdfgen`. The page size `letter` comes from `reportlab.lib.pagesizes` and unpacks into a width and a height. Each string and line is placed by coordinates, with vertical positions written as offsets such as `height - 100`. The file is written by `c.save()`.

```python
from reportlab.lib.pagesizes import letter
from reportlab.pdfgen import canvas

c = canvas.Canvas("hello.pdf", pagesize=letter)
width, height = letter
c.drawString(100, height - 100, "Hello World!")
c.line(100, height - 140, 400, height - 140)
c.save()
```

Platypus is the second style, which the skill uses for documents with multiple pages. Instead of giving coordinates, the code appends elements to a `story` list: a `Paragraph` paired with a named style, a `Spacer`, or a `PageBreak`. A `SimpleDocTemplate` then builds the list into the PDF.

```python
from reportlab.lib.pagesizes import letter
from reportlab.platypus import SimpleDocTemplate, Paragraph, Spacer, PageBreak
from reportlab.lib.styles import getSampleStyleSheet

doc = SimpleDocTemplate("report.pdf", pagesize=letter)
styles = getSampleStyleSheet()
story = []
story.append(Paragraph("Report Title", styles['Title']))
story.append(Spacer(1, 12))
story.append(PageBreak())
story.append(Paragraph("Page 2", styles['Heading1']))
story.append(Paragraph("Content for page 2", styles['Normal']))
doc.build(story)
```